Tutoring in social science and the humanities calls for helping students understand concepts "in a more humanized way," which makes a model's communication style especially important there. That is the view of Dr. Nick Yuan, Solvely's co-founder and AI Lead, who found some other models rigorous but closer to a chatbot, while Claude felt personalized, "like you're actually talking to someone." According to Anthropic's case study, these language capabilities were the first advantage Solvely discovered in Claude.